**Q: After moving to `@anthropic-ai/sdk` 1.0.0, my TypeScript code that maps over beta message blocks says `content` might be undefined. I already rule out strings. What's left?**

In v1 of the Claude API TypeScript SDK (API version `2026-10-21`), `BetaMessageParam` is a union with one type per role, and the system type's `content` is optional. Excluding a string therefore no longer proves that you have an array. Test for the array directly:

```typescript
// Before
const types =
  typeof message.content === "string" ? [] : message.content.map((block) => block.type);

// After
const types = Array.isArray(message.content) ? message.content.map((block) => block.type) : [];
```

The indexed type `BetaMessageParam["content"]` now includes `undefined` as well. Where you mean the content of a user or assistant message, annotate with `BetaMessageContentParam`.